**Claude in Apple's Foundation Models framework: local or server?**

Server. The beta Swift package that Anthropic announced on June 9, 2026 adds Claude to Apple's Foundation Models framework as a server-side `LanguageModel`. That sets it apart from Apple's own model, which runs on the device. Both are reached through the `LanguageModelSession` API, but requests handed to Claude are served remotely, while quick, local tasks can stay on the device with Apple's model.